**`provider_config` and `status` on External Storage**

`provider_config` and `status` are two nested objects in the example response of the Claude API's beta Activate External Storage method, which verifies a pending bucket in the organization's own cloud account. For an AWS bucket, `provider_config` holds `account_id`, `bucket_name`, `region` and a `type` of `"aws"`. The `status` field is an object rather than a plain string, and it carries its own `type`:

```json
{
  "provider_config": {
    "account_id": "111122223333",
    "bucket_name": "acme-safety-retention",
    "region": "us-east-1",
    "type": "aws"
  },
  "status": {
    "type": "pending_configuration"
  }
}
```